Thirty days is how long a temporary conversation is kept, for safety, when a Team or Enterprise member chats with Claude in incognito mode. An organization's data retention policy may make the period longer. The member won't find the conversation in chat history during that time, since incognito chats aren't saved there, but the retention period applies regardless.